Bundles are named sets of access that the Claude Tag API attaches to a Slack channel. Timing matters when approving a channel for Claude. First set up the channel with `enabled` (`Enabled` in C# and Go) set to `true`, and right after that attach each Bundle that the channel needs. Following that sequence gives Claude its tools in the channel's first session. The API is a beta, open to Claude Enterprise organizations only.